**Two types for one tool input, deliberately**

Code that expects a streamed Claude tool call to keep one data type throughout will meet two. The first event presents the input as an object, and the later events present it as pieces of text. The Claude Messages API does this intentionally, because the two values serve different purposes. Holding a position in the content array is the role of the object, `input: {}` in `content_block_start`. Supplying the actual arguments is the role of the strings, the `partial_json` fragments in `input_json_delta` events, which the client joins and then parses.